`allowLocalBinding` is a `bool` key in the Python Agent SDK's `SandboxNetworkConfig`, the dictionary under `network` in the sandbox settings. Its default is `False`. On macOS, setting it to `True` allows sandboxed processes, dev servers for example, to listen on ports and to connect to localhost. Like the other network keys, it applies to sandboxed Bash commands when the sandbox's `enabled` value is `True`.

```python
from claude_agent_sdk import ClaudeAgentOptions

options = ClaudeAgentOptions(
    sandbox={"enabled": True, "network": {"allowLocalBinding": True}}
)
```